**An absent security control is not a passed one**

A report that marks every unlisted security control as passed would be wrong. The Claude Compliance API can leave a control out of an organization's security posture, for instance when the control concerns a feature the organization cannot have, and that absence does not count as passing. There is also no second page where the entry could be waiting: `GET /v1/compliance/organizations/{organization_id}/security_posture` has no pagination and puts everything in one non-empty array named `controls`.